`normalize_subtasks` shows the only plan shape that the Claude API's Python orchestration mode example accepts: a flat list of strings, one per subagent.

```python
return [task.strip() for task in raw if isinstance(task, str) and task.strip()]
```

The example is kept small on purpose, so nothing in that list can express a branch, a loop or a reduce step. A production harness typically lifts the restriction by letting the model emit a short orchestration program, which the harness then runs inside an isolated interpreter.